**Can deployment config alone supply the workspace header?**

*We authenticate to the Claude API with an API key from a C# service. Ops would prefer no code change, so the plan is to define `ANTHROPIC_WORKSPACE_ID` and let the SDK turn it into a header. Will that work?*

It won't. When the Anthropic C# SDK client uses an API key, setting `ANTHROPIC_WORKSPACE_ID` sends no header. To get `anthropic-workspace-id` onto your requests, add it in code through `ClientOptions.ExtraHeaders`, which attaches a header to every request from the client:

```csharp
AnthropicClient client = new(new ClientOptions
{
    ExtraHeaders = new Dictionary<string, string> { ["anthropic-workspace-id"] = "wrkspc_..." },
});
```

If the client already exists, `client.WithOptions(...)` can set `ExtraHeaders` on a copy and leaves the original as it is.